**We're designing a support product on Claude Managed Agents, and the plan assumes that each session's usage gets tied to the client company it serves. Is that a safe assumption?**

It isn't. On Claude Platform, requests are tied to an end customer through a user profile, whose `uprof_` ID travels in the `anthropic-user-profile-id` header. Claude Managed Agents sessions ignore that header, so their usage isn't attributed to any end customer, even when your code sends a valid ID.

If you use Managed Agents to serve end customers, contact your Anthropic account team. The header does attribute requests on the Messages API, token counting, Message Batches and OpenAI SDK compatibility calls.